**Q: The user types something while Claude Sonnet 5.5 is running tools. How do I pass it along?**

Put it in the `user` message that returns the tool results, as a `text` block after the last `tool_result`. This is the Messages API pattern for both Claude Sonnet 5.5 and Claude Haiku 5.5:

```json
{
  "role": "user",
  "content": [
    { "type": "tool_result", "tool_use_id": "toolu_01", "content": "12 passed, 0 failed" },
    { "type": "text", "text": "Also update the changelog before you finish." }
  ]
}
```

Avoid relaying the words through a `role: "system"` message on these models. Their training against prompt injection through tool results means they might regard a system message in that spot as untrusted and disregard it.